Where does the secret go? That question comes up in code review for a concert-venue staffing app, where a teammate has written the handler for agent event notifications but passes no key to the verification call.

Nothing is missing from the call. In the Anthropic Java SDK, a client built with `AnthropicOkHttpClient.fromEnv()` reads the webhook signing secret from the `ANTHROPIC_WEBHOOK_SIGNING_KEY` environment variable. The Claude Managed Agents (beta) method `client.beta().webhooks().unwrap(...)` then uses that secret when it checks a webhook's signature and timestamp and parses the event, and it throws `AnthropicWebhookException` otherwise.

```java
// ANTHROPIC_WEBHOOK_SIGNING_KEY is set in the server's environment
var client = AnthropicOkHttpClient.fromEnv();
```

The fix belongs in deployment: set that variable on the server. It is separate from the API credentials, which `fromEnv()` resolves from `ANTHROPIC_API_KEY`, `ANTHROPIC_AUTH_TOKEN` or an `ant auth login` profile.